**`new MantleClient(awsRegion: ...)`**

This expression creates the Anthropic PHP SDK's client for Claude on Amazon Bedrock (`bedrock-mantle`). The full class name is `Anthropic\Bedrock\MantleClient`, and `awsRegion` is a named constructor argument that carries the AWS region.

```php
use Anthropic\Bedrock\MantleClient;

$client = new MantleClient(awsRegion: $region);
```

Here `$region` stands for the region value that the application supplies. The argument is spelled in camelCase with the `aws` prefix, and it is passed by name to the constructor.